Not every app has a library that chooses the right signing key for an ID token from a Claude sign-in, which is a Beta Service. Such an app handles key selection itself, but it still hands the final signature check to a cryptography library for its language, supplying the key it selected. The keys it chooses among come from a location listed in the discovery document under `jwks_uri`.